**Does Terraform wipe a Claude Tag channel's reply mode if I omit it?**

No. A channel's reply mode, `reply_mode`, keeps its stored value when your configuration for `anthropic_beta_claude_tag_slack_channel` leaves it out.

It's reasonable to wonder, because the Anthropic Terraform provider treats other settings the opposite way. It clears `enabled`, `instructions`, `model`, `environment_id`, and `guest_policy` whenever you omit them, and the channel then inherits those values. Even `settings = {}`, which clears all five, leaves `reply_mode` as it was, since reply mode isn't in that group. This applies to the beta Claude Tag API, which is available only to Claude Enterprise organizations.